An invalid sample input on a tool definition normally draws a 400 from the Claude API. For instance, `{"location": "New York, NY", "unit": "kelvin"}` does not fit a schema whose `unit` allows only `celsius` and `fahrenheit`. The rejection is not guaranteed, however, and the check may be skipped, for example when the JSON Schema in `input_schema` contains `pattern`. Developers should run their own validation, comparing each item of the tool's `input_examples` array with `input_schema`.